A repository's `.claude/skills` directory, which holds project skills for Claude Code, is the home for team standards. A company's brand guidelines fit there, as do its preferred fonts and colors for web design. Skills in this directory are committed with the code, so each person who clones the repo has Claude working from those shared standards.